# Troubleshooting: Code Review ignored an `@` line in REVIEW.md

**Symptom.** Claude Code's Code Review reads your root `REVIEW.md` from a protected branch, but an include line (a line with only `@` and a file name or skill path) had no effect.

Open the review's check run and look for the message about skipped include lines. Some failures are counted there, and others leave the line as plain text.

**The check run counts a skipped line.** Check these causes:

- More than eight different files are included.
- A file would bring `REVIEW.md` and its includes to 150,000 bytes combined. That file is dropped whole, never truncated.
- A path of the form `.claude/skills/<folder>/SKILL.md` matches no file.
- A skill line breaks the regular-file, size, count, or blocks rule. The blocks rule requires the line to sit outside code fences, with every HTML comment and every `<pre>`, `<script>`, `<style>`, or `<textarea>` block above it closed.

This message appears for skill lines only when `REVIEW.md` is applied from a protected branch.

**The line stays as plain text.** Check these causes:

- The name matches no file beside `REVIEW.md`. Matching is exact and case-sensitive, so `@Review-API.md` misses `review-api.md`, and the check run doesn't report the miss. Root file names must also be free of spaces.
- The skill's folder name contains a space. The check run doesn't report this either, so rename the folder.
- The line is in an included file or a subdirectory `REVIEW.md`. Includes go one level deep, so move the line to the root `REVIEW.md`. Skill files handle `@` references differently.

A Markdown link to another file is never an include. Replace it with an `@` line.